**Q: Before, during or after compaction: when should a long Claude session absorb a cache-breaking change?**

After, on the first request that follows the compaction. The request that triggers the compaction still carries the whole conversation and writes it to the prompt cache again, so changing things there saves little.

Anthropic measured this on an earlier model, with issue-triage sessions that switched from low to default effort and added one tool. A session cost $0.95 USD with the changes mid-session, $0.92 USD at the compaction, and $0.75 USD just after it. Accuracy was within run-to-run noise.

That model doesn't run the prefix check. On a model that does, editing `tools` can return a 400 error, so add the tool in a message instead (beta).